Rosa teaches a weekend coding workshop and plans to let learners study a generated agent project. She wants to know what standard the example code is held to, since students tend to copy whatever they see. The project would come from `/new-sdk-app`, the command in the Agent SDK Development Plugin (agent-sdk-dev, in anthropics/claude-plugins-official) that creates Claude Agent SDK applications in TypeScript or Python.

Two of the command's notes to Claude set that standard. The first is "Ensure all code examples are functional and include proper error handling". The second is "Use modern syntax and patterns that are compatible with the latest SDK version". Claude is thus instructed to produce examples that work, that handle errors, and that follow current patterns for the newest Claude Agent SDK release. Starter files such as `index.ts` or `main.py` fall under the same expectations.